**Inference hooks: what they do and who can turn them on**

Inference hooks are a feature for Claude Enterprise organizations, and no other kind of organization has them. They put a server that the organization chooses, called the AI security server, in front of Claude. The items selected for checking are sent to that server and held until it returns a verdict, allow or deny, and only afterward does Claude process them. Prompts and tool calls are what gets checked by default. A beta capability extends checking to uploaded files and their Microsoft Purview sensitivity labels, also called MIP labels.

Configuration happens in claude.ai and needs the `organization:manage` permission. Two roles carry it: **Owner** and **Primary owner**. Someone with the **Admin** role lacks the permission and has to ask an owner to do the setup.

At any time the feature is in one of three enforcement states, set by the **Enforce verdicts** switch and the **Mode** menu:

| State | Enforce verdicts | Mode | Effect |
| --- | --- | --- | --- |
| Off | off | any | The server is never contacted, and nothing is inspected. |
| Shadow | on | **Shadow mode** | The server receives items and returns verdicts, but a deny blocks nothing. |
| Enforcing | on | **Allow the request** or **Block the request** | A deny blocks the request. |

The entry point is **Organization settings** > **Data and privacy**, where the **Inference hooks** section has a switch named **Allow for your organization**. Turning it on unlocks the settings page and always forces **Enforce verdicts** off. Allowing the feature therefore never begins inspection on its own. This also applies to a configuration that was enforcing earlier: it stays uninspected until an owner turns **Enforce verdicts** on again.